A maintenance planner is preparing for a budget meeting and wants to know what a ranking of the plant's most troublesome machines will show, so she can judge whether it answers the questions her director usually asks.

In the Claude for Manufacturing plugin, the breakdown-diagnosis skill's bad actor ranking orders assets by the downtime they cause, and each row carries seven things:

- the asset, named in the plant's own vocabulary per the `## Plant context` block
- total downtime minutes over a stated window
- failure count over the same window
- MTTR, the mean time from down to running again
- the most common reason code, with the share of events it accounts for
- a recurring theme from close-out notes, where the notes support one
- history coverage

The skill calls the close-out-notes theme its differentiated column.